**Q: So we've got our own sign-up form, and I'd love to push each person into the Zoom meeting and get a link back to show them. Is there an API call for that?**

A: There is. Zoom calls such a person a registrant, and you add one with `POST https://api.zoom.us/v2/meetings/{meetingId}/registrants`, sending `email`, `first_name` and `last_name`. The response includes a `join_url` for that registrant. The example in the Zoom plugin's Meeting Automation guide, from Anthropic's knowledge-work-plugins repository, also sends `custom_questions`, an array of `{ title, value }` objects:

```javascript
const response = await axios.post(
  `https://api.zoom.us/v2/meetings/${meetingId}/registrants`,
  {
    email: registrant.email,
    first_name: registrant.firstName,
    last_name: registrant.lastName,
    custom_questions: [
      { title: 'Company', value: registrant.company },
      { title: 'Role', value: registrant.role }
    ]
  },
  { headers: { 'Authorization': `Bearer ${accessToken}` }}
);
```